# Self-test: what can change on a live Claude Managed Agents session?

**Scenario.** An application uses Claude Managed Agents (beta). It has one agent, which is the persisted and versioned configuration, and a long session created from that agent is in progress. Answer each question before reading the solution.

**1. How do the application and the session exchange information during the run?**
Traffic flows both ways. The session streams events back to the application, and the application sends in user messages and tool results.

**2. A colleague updates the agent's system prompt with `POST /v1/agents/{id}`. Does the running session get the new prompt?**
No. The update changes the agent, so it produces a new immutable version, but the session pinned its version when it was created and keeps it. New sessions get the latest version unless they pin one with `{type: "agent", id, version}`.

**3. This one session needs a different tool list, and other sessions must not be affected. Which call fits?**
Use `sessions.update()`. It changes `tools` or `mcp_servers` on a single running session without touching the agent object.

**4. Can the same call add `vault_ids`?**
It cannot. Session creation is the only moment at which `vault_ids` attaches, so it would have had to be part of the original `sessions.create()` call.

**5. The new tool list should become the default for future sessions. What now?**
Update the existing agent through `POST /v1/agents/{id}`, which bumps its version, and do not create a second agent. If the agent is managed with the `ant apply` CLI command, edit its file and re-run the command instead.